**On-call handoff: preserved-thinking errors after the platform move**

For whoever has the pager next. We now reach Claude Fable 5.1 through a cloud platform as well as the Claude API, and our harness still rewrites earlier turns in places. Preserved thinking rejects or drops a `thinking` block when the conversation before it has changed.

**The move did not remove the check.** It runs on Amazon Bedrock, Claude Platform on AWS, Google Cloud and Microsoft Foundry. Do not assume that the controls came along. They are a request header plus a field taking `drop_block` or `error`. Beta names are the same wherever a platform offers them, yet each beta lists its own supported platforms.

**Where to look.** On every platform the response is the only place the result is visible. A successful (200) response without the diagnosis header proves little, because each platform decides whether to forward it on a 200.

**If this check returns a 400 on a platform without the controls.** The opt-in test does not apply there. Strip the thinking and retry, then record the strip and persist it.

**If someone wants visibility into live traffic.** Where the controls exist, send the header, leave the field unset, and log the `thinking_mismatch_allowed` entries. That record-only pass exposes our edits without altering what the model receives. It is not silent on models that enforce the check by default, such as Claude Fable 5.2, where the header alone still gets the 400.

**What not to do at 3 a.m.** Do not paste the field into production code as a quick patch. Every request carrying it becomes enforced, and each conversation that breaks today would lose its reasoning or fail immediately.